**What `/loop` does with its arguments in Claude Code**

`/loop` is a bundled skill in Claude Code that runs a prompt on repeat while the session stays open. The interval and the prompt are each optional.

```text
/loop 5m check the deploy
/loop check the deploy
/loop
```

The first form has both parts and runs your prompt on a fixed schedule. The second has only a prompt, so Claude chooses the interval each iteration. With only an interval or with nothing, as in the third form, the built-in maintenance prompt runs, or your `loop.md` file if one exists.